A file called `4471-B-RevC-final-v2.pdf` appears to announce Rev C, but the name reflects nothing more than a person's typing. To learn which revision a drawing really is, Claude is directed to look at the title block on the drawing itself and to disregard the filename as evidence. The example and the instruction both come from the revision check in the `supplier-quote-request` skill, part of the Claude for Manufacturing plugin.